# Decision Guide: `/compact`, `/clear` or CLAUDE.md in Claude Code

A long Claude Code session eventually crowds its context window, the limited space that holds Claude's working memory. Two commands free that space, and they differ in what survives.

| Option | What it does | What remains |
|---|---|---|
| `/compact` | Manually compacts everything up to the current point | A memory of the earlier work, though details can be lost |
| `/clear` | Removes everything | No memory of the previous session |
| CLAUDE.md file | Stores what Claude should remember | Knowledge that carries across sessions |

**Are you in the middle of a feature and close to the limit?** Choose `/compact`. You need to keep going, and the context that relates to this feature is worth keeping. Compaction summarizes important details and removes unnecessary tool call results, so you regain room without starting over. Remember that a summary may leave something out.

**Are you about to begin a different feature?** Choose `/clear`. The old conversation could introduce bias into the new work, and an empty context avoids that.

**Will Claude need a piece of information in later sessions too?** Write it into your CLAUDE.md file. Since `/clear` retains nothing from the previous session, knowledge such as project commands, important notes or the architecture belongs in that file, where Claude does not have to rediscover it from scratch.

These two commands are a rule of thumb keyed to one question: same feature or new feature. For example, a developer halfway through a checkout form runs `/compact`, and the same developer moving on to a search page runs `/clear`.